Theo, a Primary Owner, opens the Claude for Government organization admin portal to give a reporting script access to spending data. He can pick the option for audit events, but he can't select the one for usage.

The likely cause is a setting that is off. When someone creates an admin API key, the read-only credential that scripts use in place of signing in, each option under **This key can read** depends on its own setting:

| Choice | Setting that must be on |
| - | - |
| **Compliance activity feed** | **Compliance API** |
| **Usage and cost reports** | **Analytics API** |

Theo's role is not the obstacle: Owners, Primary Owners, and tenant administrators can all select a choice once its setting is on. With the **Analytics API** setting on, he can select **Usage and cost reports** under **Settings > Admin API keys**.